Priya has one free evening for a practice essay and wants to know who decides the topic, and whether she could end up writing on something her exam never covers. With the `/law-student:bar-prep-questions` skill, from the law-student plugin in Anthropic's claude-for-legal repository, there are two routes to a topic: Claude draws it from the weak areas recorded in her practice profile, or she names it herself. Either way, one limit applies. The subject is "constrained to subjects tested on the student's exam." The skill explains elsewhere why scope matters: the NextGen Bar Exam and the traditional UBE test materially different subjects, and it calls studying the wrong list "the one mistake that isn't recoverable."